# Standalone versus connected: /policy-lookup compared

The `/policy-lookup` command in the human-resources plugin (from Anthropic's repository anthropics/knowledge-work-plugins) explains company policies. What it can draw on depends on which connectors are present. A connector is a link to one of the company's tools, and the skill refers to each kind with a placeholder name that begins with `~~`.

| Setup | What the skill provides |
|---|---|
| Standalone, nothing connected | The user asks any policy question in plain language, or pastes the employee handbook for Claude to search, and gets a clear, jargon-free answer. This mode always works. |
| `~~knowledge base` connected | Claude is told to search the employee handbook and policy documents automatically and to cite the specific document, section and page number. |
| `~~HRIS` connected | Claude is told to pull details specific to the employee, such as PTO balance, benefits elections and enrollment status. |

The two connectors add different things. With a knowledge base, Claude searches the policy documents itself instead of relying on pasted text. An HRIS, a human resources information system, contributes facts about one particular person, such as a PTO (paid time off) balance.

Three guardrails are stated without any condition about connectors. The skill instructs Claude always to cite the source document and section. If no policy turns up, Claude should say so clearly and not guess. When a question is a legal or compliance matter, Claude should recommend consulting HR or legal directly. Citation is therefore expected in every setup, and the knowledge base connector makes it more precise by adding the page number to the document and section.